**The Notion API's `/users` endpoints**

`GET /users` lists all users in a Notion workspace, both people and bots, and takes the parameters `start_cursor` and `page_size`. `GET /users/{id}` returns one user. `GET /users/me` returns the integration's bot user, and the notion-api skill's reference in the anthropics/claude-tag-plugins repository describes that call as "Good for auth sanity checks."